Priya builds a tool that writes product descriptions for a furniture retailer through the Claude API. Her prompt runs to twenty lines, and she has spent a week polishing the formatting rules near the bottom. The top still begins with a rambling paragraph about the company's history, and the results remain uneven.

Anthropic's "Building with the Claude API" course on Claude Academy points her to the other end of the prompt. According to the course, the first line is the most important part of the entire request. It sets the stage for everything that follows, and getting it right can dramatically improve results. Priya should therefore rewrite the opening before anything else. She moves the company history down and starts with the task itself: "Write a product description for the furniture item below."